The answer format of the icd10-cm-skill, in the healthcare plugin of anthropics/healthcare, has Claude end its reply with ICD-10-CM codes on their own labeled lines:

```
First-listed: E11.65
Secondary: I10, Z79.4
```

Separate labels make it unambiguous which diagnosis is first-listed. Each code appears exactly as the ICD-10 Codes connector returned it, with dots included. Reformatting for a particular claims system is not done in this reply; it happens downstream.